**Left-out response: first running result, then a final result**

The first running result is the `tool_result` block with `status: "running"` that makes a call async on the Claude Messages API. If it sits in the last `user` message, Claude's response was left out of `messages`, and the final result arrives, replace the block with the final result alone. Keep what identifies the work, such as the job ID:

```json
{
  "role": "user",
  "content": [
    { "type": "tool_result", "tool_use_id": "toolu_01", "content": "Job 12: 227 passed, 1 failed: test_login" }
  ]
}
```

The API accepts a block with both texts, but still-running wording can lead Claude to call the `wait` tool and not report the outcome.